A customer complaint arrives through the sales plugin, influences a priority decision made in the product plugin, and that decision rests on usage data supplied by the data plugin. Anthropic uses this chain to explain why layered plugins amount to more than the sum of their parts: the context one plugin holds informs the rest, even though any of them is already useful alone. Anthropic calls this the compounding effect of layering plugins in Claude Cowork, and describes it in the product management part of its guide "How teams at Anthropic use Claude Cowork."